Forty lines of retry code sit in the backend of a veterinary reference tool. They detect when Claude Opus 5.5 declines a dosage question, rebuild the request and send it to a second model.

Server-side fallback moves that job into the Claude API. When a safety classifier refuses a request that includes `fallbacks`, the API retries it on a different model. The feature is in beta, also on Claude Models on Google Cloud (Anthropic managed), and uses the beta header `server-side-fallback-2026-07-01`.

```json
{ "model": "claude-opus-5-5", "fallbacks": "default" }
```

`"default"` lets the refusal's category select the model. A list of 1–3 permitted fallback models, tried in order, is the alternative. Keep some refusal handling: only classifier refusals trigger a fallback, a refusal in an excluded category stands, and default routing is one level deep. Batch processing doesn't accept `fallbacks`.